**First week with Claude Managed Agents, and I'm stuck on something basic. I want the agent to fix the typos in a Markdown guide I attach, but attached files apparently can't be changed. How does proofreading work then?**

The agent produces a second file. In Claude Managed Agents (beta), a file mounted in the session's sandbox is a read-only copy, so a modified version goes to a new path within the sandbox and the mounted copy stays as it was.

Suppose the guide has a `mount_path` of `/guide.md`. The agent reads `/mnt/session/uploads/guide.md` and writes the corrected text somewhere else. When you want to download the result, ask for a path such as `/mnt/session/outputs/guide-fixed.md`, because files in `/mnt/session/outputs/` become available through the Files API, scoped to the session. On Amazon Bedrock, sessions get files without the Files API.